**Case view in the full `report.html` viewer**

The full viewer is the version of the build-eval `report.html` that shows each case of a Claude app eval inside the report. Clicking into a case on its Transcripts tab displays the system prompt, every tool call with its result, and the model's response. The grade and the reasoning of the judge, the model that scored the output, appear alongside. Case artifacts such as input images or generated plots render there as well, once the `attachments` slots have been filled.